A developer's browsing agent receives the address `example.com` with nothing in front of it, and later just the word `back`. His code hands both straight to the browser as if they were complete web addresses.

In the Anthropic Python SDK's beta browser toolset (`browser_toolset_20260801`), the `navigate` member receives `input.url` exactly as the model wrote it, or one of the words `back`, `forward` and `reload`. Interpreting that value is the job of his driver, the class that subclasses `BetaAbstractBrowserToolset20260801`.

The driver should read an address the same way as his `url_policy`, the check that the SDK runs on each `navigate` address before the call reaches the driver. It adds `https://` when there is no scheme, so `example.com` becomes `https://example.com`. It also refuses every other scheme that he does not mean to open, such as `javascript:`, `view-source:`, `data:` and `file:`.